**Does a trailing slash on `issuer_url` matter for Anthropic WIF?**

Yes. Workload Identity Federation (WIF) requires the `iss` claim, the JWT field that names its issuer, to equal the `issuer_url` you registered exactly. Registering `https://idp.example.com/` while your tokens carry `https://idp.example.com` makes the token exchange fail with `401 authentication_error`. A difference in scheme fails the same way.

Print the claim from the JWT you sent and compare it byte for byte with the registered value:

```bash
jq -rR 'split(".")[1] | gsub("-";"+") | gsub("_";"/") | @base64d | fromjson | .iss' <<< "$JWT"
```

The response message won't mention the issuer. It reads `Authentication failed`, as it does for every denied assertion.